Negotiating capital should not be spent on SLAs for a survey tool or another nice-to-have product, so Claude passes over uptime terms unless the business truly relies on the service staying up. Where it does rely on it, the review looks at the committed uptime, whether it is measured monthly, quarterly or annually, the calculation, cap and sole-remedy status of service credits, exclusions for scheduled maintenance, and the interaction between credits as sole remedy and the liability cap. The guidance is from saas-msa-review, a skill in the commercial-legal plugin of Anthropic's claude-for-legal repository.